A bundle for the server alone is the right choice when a Claude Tag authorization server is reconnected and the **Access bundle** list doesn't offer its original bundle, or the dialog shows no list. Create it in the connect dialog, then choose where it applies, adding only the places where the connection applied before. An existing bundle is a poor fit for two reasons. The connection would reach every place that bundle already covers, and any place you added would get everything else in the bundle.